The PROTAC story, taken from lectures, is the example that the Problem Inversion Strategies reference in Anthropic's Bio-Research plugin uses for Comparable Goal Substitution, the strategy of replacing an unreachable goal with an equally valuable one. Goal A, which failed, was to degrade a specific therapeutic target. Goal B, which was achieved, was to map which kinases are degradable. The reference rates B as more impactful because it offers a general principle plus method validation, and it records an important discovery: target engagement does not equal degradation.